**Q: In Ruby, do I have to trigger the tools myself after Claude asks for one, if I want a chance to check their output first?**

You don't. With the Claude Ruby SDK's tool runner (beta), `runner.next_message` has already executed that turn's tools and appended their results by the time it returns. What it has not done is send them: that waits for the next request.

The window between those two steps is your inspection point. Ruby offers no method that returns the tool results directly, so read them from the end of the runner's message history:

```ruby
message = runner.next_message
tool_results = runner.params[:messages].last
```

After a tool turn, that last entry is a user-role message whose content holds the `:tool_result` blocks Claude will receive next.